**Too many AWS principals can get an Anthropic token**

During a review, a team finds that anyone who can assume any IAM role in account `123456789012` is able to obtain a federated Anthropic token. The cause is a Workload Identity Federation rule whose subject is `arn:aws:iam::123456789012:role/*`, a pattern covering every role in the account. Naming the complete role ARN and dropping the trailing `*` keeps the other roles from matching. For a role called `inference-worker`, the rule's `subject_prefix` becomes:

```json
"subject_prefix": "arn:aws:iam::123456789012:role/inference-worker"
```